**Motley: a briefing**

Motley is a plugin listed in the Claude marketplace, on the page claude.com/marketplace/plugins/motley. The company that made it is Motley Stories AG, and the listing carries the label "Anthropic verified". The two names have different roles: Motley Stories AG is credited as the maker, while Anthropic's name appears in the verification label.

The listing describes the plugin in one sentence: "Query your business data through a semantic layer of shared metric definitions, and power reports, dashboards, and automations with live data."

That sentence names two jobs.

The first is querying. A user of Motley queries their own business data, and the query passes through a semantic layer. In the listing's wording, this layer consists of metric definitions, and those definitions are shared.

The second is supplying data to other work. According to the listing, Motley powers three kinds of output, which it names in this order:

1. Reports
2. Dashboards
3. Automations

The listing says that Motley powers all three with live data.

In short form, Motley is the plugin, Motley Stories AG is its maker, the Claude marketplace is where it is listed, and "Anthropic verified" is the status shown beside its name.